When listing skills with the public beta Anthropic Terraform provider calls for `anthropic-beta` header values beyond those set at the provider level, the extra values can be supplied on the data source. The `anthropic_beta_skills` data source has an optional List of String argument for this, named `betas`. Whatever it contains is sent in addition to the provider's own `betas`.

```hcl
variable "skill_betas" {
  type = list(string)
}

data "anthropic_beta_skills" "with_betas" {
  betas = var.skill_betas
}
```